`gh api` stands in for `gh pr create` when a session on a Claude Code self-hosted runner has the built-in `gh`, which Claude Code v2.1.287 or later can provide on runners that use Anthropic-managed git and have no GitHub CLI in the image. This call opens a pull request:

```bash
gh api repos/{owner}/{repo}/pulls -f title='Fix' -f head='my-branch' -f base='main'
```

The built-in `gh` substitutes the current repository's values for `{owner}` and `{repo}`. Self-hosted environments are in public beta on Team and Enterprise plans.